Claude pooled budgets, which give a group one shared monthly amount, are offered on two kinds of plan. The first is usage-based Enterprise plans. The second is Standard or Premium seat plans, provided that usage credits are enabled. On those seat plans the scope is narrower, because a pooled budget there applies only to usage credits.